**The `auto` permission policy**

`auto` is a Managed Agents `permission_policy` type under which the server decides each tool call individually. It looks at the tool, its input and the session content so far, then allows a call judged safe and denies one judged high-risk. When the server cannot reach a judgement, the call evaluates to ask, or for some causes to deny, for example when the organization is out of credits or has reached a spend limit. It is configured through the Claude API's beta Create Agent endpoint (`POST /v1/agents`, `anthropic-beta: managed-agents-2026-04-01`).

```json
{"name": "bash", "permission_policy": {"type": "auto"}}
```